To call Zoom APIs on a user's behalf, an app first needs that user's permission and then an access token. The user starts by clicking "Connect with Zoom" and is redirected to the Zoom authorization URL. After the user grants permission, Zoom redirects back with an auth code. The app exchanges that code for an access token and then calls the APIs with the token. These six steps make up the OAuth 2.0 flow set out in the authentication reference of the partner-built Zoom plugin in Anthropic's knowledge-work-plugins repository.